An airport operator's administrator marked a Claude Enterprise security control as Completed and sees Passed on the Security posture page, but the team's morning email still lists it in red. The email script seems broken, yet it reports the data faithfully.

When an automatic control's check fails while a Completed attestation is in effect, the page shows Passed and the Compliance API's Security posture response gives `rating` `failed`. A count built on the API can thus show more failures and fewer passes than the page. The `failed` rating also includes controls attested as Failed (`control_failed`).

The `passed` rating needs a second look too. It includes every control with an accepted risk in effect, identifiable by `status` `failed_check_accepted_risk` or `attested_accepted_risk`. The developer adds `status` to each line of the email and a footnote that the page may disagree.